**What a user profile delete removes on Claude Platform**

A user profile is the record, identified by a `uprof_` ID, that you create for one end customer. `DELETE /v1/user_profiles/{id}` removes the profile along with the details you supplied for it, among them `name`, `external_user_details`, and `metadata`. The operation is permanent. It is meant for two situations: the end customer closes their account, or the end customer asks you to erase their data.

Two kinds of data outlive the delete. Anthropic retains the trust and safety records that it keeps about that user profile ID. Your workspaces also remain, together with what they store, such as files and message batch results.

In the Python SDK the call looks like this, with the stored ID in `profile_id`:

```python
client = anthropic.Anthropic()

deleted = client.user_profiles.delete(profile_id)

print(deleted.id)
```

A successful response echoes the ID and carries `"type": "user_profile_deleted"`.

The effects reach different endpoints at different times. Once the profile is gone, the user profile endpoints answer with a `404` for that ID. Inference requests that carry the ID can keep succeeding for up to about 10 minutes. Past that window, the platforms that check the ID on every request refuse those requests with a `400`. Whatever platform you use, remove the deleted ID from your requests.